The Cube is Cox Communications' AI-curated data architecture, a six-layer model built when the company rebuilt the data layer beneath its agents. Its lower layers reference the classic machine learning Cox already had and add new signals and feature stores. Eric Pace, Cox's Head of AI, said in Anthropic's June 29, 2026 case study that the upper layers are "where we inject Claude models behind the scenes to drive insights or intelligence that we couldn't get before."